**Q: My MCP tool has an `outputSchema`, and the upstream API sends back more fields than I declared. What's the cleanest way to build the structured result?**

Build it from the schema rather than passing the upstream object through. In v2 of the MCP TypeScript SDK, the `outputSchema` that the server advertises disallows extra fields. For that reason the mcp-builder skill's SDK v2 guide, in the anthropics/skills repository, advises producing `structuredContent` by parsing the raw data with the schema:

```typescript
UserSchema.parse(raw)
```

In this example `UserSchema` is the schema and `raw` is the data from the upstream API. The parse has a second benefit that the guide points out: it also validates the upstream data.